`inferenceBedrockBaseUrl` takes on a specific role when Claude Desktop on 3P uses Bedrock together with `inferenceIdpOidc`, the OpenID Connect identity provider key available since version 2.7032.0 and used when `inferenceCredentialKind` is `external-idp`. In that setup, `inferenceBedrockBaseUrl` must point to a proxy that checks the user's token, because Amazon Bedrock itself does not accept a token from the identity provider. A second key is part of the same setup: the administrator lists the models in `inferenceModels`. The proxy must check the token's audience (`aud`), or it accepts any token from the tenant.